When a home-renovation estimator closes a job, its backend should discard the agent run that drafted the quote. A new hire's pull request deletes the shared runtime setup instead, mixing up two objects that both have a delete call.

In Claude Managed Agents (beta), the run is a session and the setup is an environment. The Anthropic Java SDK gives each its own resource. Removing a session is a call on `sessions()` that takes the session's ID:

```java
// Delete a session
client.beta().sessions().delete(session.id());
```

The call in the pull request is a separate one, made on `environments()` with an environment ID:

```java
client.beta().environments().delete(environment.id());
```

That second call works only if no sessions reference the environment, so it does not fit a setup that other quotes still use. The job-closing code should call `client.beta().sessions().delete(session.id())`.